The accumulator helper and the manual pattern are the two options for assembling Claude Managed Agents event deltas (beta) into live preview text. Every SDK that supports event deltas includes the helper, which tracks the content block `index` (`Index` in C# and Go). In Python, with `previews` as a dictionary keyed by event ID:

```python
preview = accumulate_managed_agents_event(previews.get(event.event_id), event)
```

The manual pattern keeps a temporary map and reconciles it with the buffered event for each model request. It is written against the generated event types, works in any language, and serves custom bookkeeping.